**Q: I'm writing the handler for the call that disables a federation rule on a workspace. I assumed a DELETE would come back empty. Is there a body to parse?**

There is. A successful (200) response from the Claude API's beta Remove Federation Rule Workspace endpoint returns JSON with three fields:

```json
{
  "federation_rule_id": "federation_rule_id",
  "type": "federation_rule_workspace_deleted",
  "workspace_id": "workspace_id"
}
```

`type` is `"federation_rule_workspace_deleted"`. `federation_rule_id` is a string holding the tagged ID of the workload identity federation rule, and `workspace_id` is a string holding the tagged ID of the workspace named in your delete request. Removal is idempotent, so the request also succeeds when the rule's enablement for that workspace had already been removed.